When a user returns to a platform's app with an access denied error after trying to approve linking of a Claude Console organization, the reason may be the user's role. Apps should anticipate this and offer a path for forwarding the request to an administrator. A single sign-off is enough for the entire organization, and the connection survives that person's departure because the organization owns it. In the linked billing beta, that sign-off must come from a user with the Admin or Billing role.